A data science manager, Yuki, asks her analysts to run a scanning tool by hand whenever Claude changes a file or notebook. They forget, and she wants the scan to happen first and to stop the change when it fails.

A `PreToolUse` hook in the Claude Code JSON of the Enterprise Admin Console does this on Claude Code 2.1.336 or later:

```json
{
  "hooks": {
    "PreToolUse": [
      {
        "matcher": "Write|Edit|NotebookEdit",
        "hooks": [
          {
            "type": "command",
            "command": "/opt/corp/bin/license-scan",
            "args": ["--stdin"],
            "onFailure": "block"
          }
        ]
      }
    ]
  }
}
```

The matcher selects Claude's Write, Edit, and NotebookEdit tools, so the program runs before Claude uses any of them. `"onFailure": "block"` blocks the change if the program fails. Her administrator must install the program on each analyst's computer first; where it is missing, every matching call is blocked.